Two editors at a publisher keep asking Ingrid to send them the style-checking workflow she built for Claude. On Team and Enterprise plans she can share that skill directly, provided an owner has sharing enabled.

1. Find the skill she created.
2. Click the three-dot menu (...) next to it and select "Share."
3. Choose specific people by entering names or emails. On Enterprise plans only, with the Share with groups toggle on, she can pick a group that the organization has already set up.
4. Click "Share."

For specific people, sharing creates a link that opens the item, and the skill shows Ingrid's name as owner. It appears grayed out in recipients' skills lists until they enable it. The exception is on Enterprise plans, where a skill shared with specific people can arrive already turned on.